In a news digest app for Mac, the summary appears on screen as it is written, but the text keeps repeating: the opening words show up again and again. The developer appends each streamed piece to a string, assuming that every piece holds only the new words.

With Claude for Foundation Models, the beta Swift package that runs Claude through Apple's Foundation Models framework on the OS 27 betas, `streamResponse(to:)` on a `LanguageModelSession` does deliver the response incrementally. Each element, however, is a cumulative snapshot containing the whole response so far. It is not a delta.

```swift
let stream = session.streamResponse(to: "Summarize today's top science stories.")
for try await partial in stream {
  print(partial.content)
}
```

The fix is to replace the displayed text with `partial.content` on every iteration instead of concatenating it to what was already shown.